**From containment to root cause: the companions of an NCR**

Acting on a nonconformance report (NCR) takes more than the report. Stopping suspect parts calls for per-location actions sorted by urgency, with owners left unassigned. Judging repeat problems calls for related earlier records and word on whether the last fix held. A customer may need a drafted escape notification, and the `root-cause-capa` skill needs a structured NCR that it can consume untransformed. Tracking needs a register row on each run, whether or not it was stored, plus an in-place update of the Quality Register. Claude for Manufacturing's `ncr-writeup` skill outputs all of these.